**Worked example: which reminders render in a Claude agent loop**

A turn-scoped system message (Messages API, beta header `mid-conversation-system-clear-at-2026-08-21`) is a `role: "system"` message with `clear_at: "next_user_message"`. Its chief use is a per-turn reminder in a tool loop, appended after the `user` message that carries `tool_result` blocks whenever the model should see it. Consider a later request to `claude-opus-5-6` whose `messages` array looks like this:

| Index | Role | Content |
|---|---|---|
| 0 | user | "Fix the failing test." |
| 1 | assistant | thinking block, `tool_use` reading `test_auth.py` |
| 2 | user | `tool_result` |
| 3 | system, turn-scoped | "Request independent reads in one turn." |
| 4 | assistant | thinking block, `tool_use` reading `auth.py` and `tokens.py` |
| 5 | user | two `tool_result` blocks |
| 6 | system, turn-scoped | "Request independent reads in one turn." |
| 7 | system, turn-scoped | "The shell exited with status 137." |

Index 3 rendered (its text reached the model) on the earlier request, when it ended the array. Now index 5 follows it. That message contains only tool results, yet it counts as a user message, so the model no longer receives the text at index 3.

Indexes 6 and 7 have no user message after them. Consecutive turn-scoped messages in that position all render, in the order written, so Claude Opus 5.6 reads the reminder first and the shell notice second.

The reminder appears twice in the array but reaches the model once. Only copies after the last user message are visible, which is why old copies are left in place without accumulating in the prompt. Keeping index 3 also leaves the conversation before the thinking block at index 4 unchanged.